A CFO glancing at the plan for a new entity wants to know where in the process the numbers get checked and where cost basis is worked out, since those are the parts she will review.

The roadmap that the `tres-onboarding` skill of the TRES Finance plugin for Claude Code presents covers this in its middle three steps:

- Step 3, Validate Balances, cross-checks TRES balances against on-chain sources.
- Step 4, Reconciliation, reviews and resolves any balance gaps.
- Step 5, Cost Basis, configures and runs cost basis calculation.

They follow wallet upload and data collection, so there are balances to check by the time Step 3 starts. Each step is handed to its own skill: `tres-asset-balance-validation`, `tres-recon-gaps` and `tres-cost-basis`, in that order.